**I've come across proposals for `resources/create` and `resources/stream`. Which SEPs are those, and who is sorting out the overlap?**

They come from two MCP proposals. SEP-2571, Resource Submission for Agent Coordination, proposes `resources/create` and `resources/delete`. SEP-2532, Resource Streaming for Binary Content Delivery, proposes `resources/stream`. Both extend the Resources primitive, and the MCP Filesystems Working Group lists reconciling proposals like these into one coherent design as a cross-cutting concern in its charter. The charter describes these method names as proposals, so treat them as candidates feeding into the group's design for Resources.